Someone who wants to launch, manage and optimize their own ad accounts through a chat conversation, and also look into the ads that any brand runs, can find a plugin listed for that purpose in the Claude marketplace. The plugin is called AdWhispr Ads & Marketing Agent, and its page is claude.com/marketplace/plugins/adwhispr-ads-marketing-agent.